A property manager named Devon has a tenant with a broken water heater. He wants to compare a few repair companies, and a list of names isn't enough. He needs to know how customers rate them and how fast they tend to answer.

With the Yelp plugin for Claude, Devon can search for any local business need and view results powered by Yelp. According to the plugin's listing in the Claude marketplace, the business results feature Yelp photos, ratings, reviews, business information, service professional response times and more. The ratings and reviews address his question about customer opinion, and the response times address his question about speed. After viewing the results, he can connect with the local businesses that meet his needs.